**Long prompts fail and short ones pass**

Designers at a cosmetics brand report that big requests to Claude sometimes fail. The developer suspects her screening server's proxy is refusing large bodies.

With Inference hooks on Claude Enterprise, where an AI security server returns allow or deny verdicts, the settings page has a **Recent errors** list. Each entry gives the time, an error type and a category. `webhook_error` points to the endpoint or the connection to it, and `relay_error` points to a failure inside Anthropic's systems.

A `DlpWebhookStatusError` entry can add the HTTP status the server returned and the size of the body Anthropic sent, for example `HTTP 413` · `1.3 MB`, which would support her theory. She should look promptly: the list holds the 10 most recent failures and clears an hour after the last. Entries never contain request content or the endpoint URL.